**Claude API key: what it is and why it needs protection**

A Claude API key is the digital key that gives access to the Claude API through a Claude Console account. It behaves much like a credit card number: if another person obtains the key and uses it, the charges land on the owner's account. One of the most frequent causes of leaks is accidental exposure by developers, who commit plaintext keys to public GitHub repositories or enter them into third-party tools. Either mistake can lead to unauthorized access and abuse of the associated account.